**I skimmed the tool list for Phoenix by HG Insights and it looked like every tool was a company lookup. Is that all it has?**

No, three of the plugin's 15 tools fall outside that group. Phoenix by HG Insights, listed in the Claude marketplace on claude.com, does have 12 tools whose names start with the prefix `company_`, such as `company_search`, `company_intent` and `company_contracts`, so these make up most of the list. Besides them, it includes two contact tools, `contact_search` and `contact_enrich`, and one tool named `web_search`. These three appear at the end of the tool list in the marketplace listing.